Two conditions must hold together for Anthropic's human review to be off in a Claude API Workspace: the Workspace's setting reads `"disabled"`, and Anthropic's approval still stands. The only other value that the setting can take is `"enabled"`. The value is the `type` of `human_review`, inside the `inference_data_privacy` object of the `BetaWorkspace` returned by the beta Create Workspace endpoint. Seeing it requires `efs-2026-10-01` in the `anthropic-beta` header and an enabled human review feature.

```json
{ "inference_data_privacy": { "human_review": { "type": "enabled" } } }
```